A solar-panel installer has a long procedure for turning roof-survey notes into a customer quote. Its developer has been pasting the whole procedure into the system prompt of every new agent, and the copies have drifted apart.

On Claude Platform, the procedure fits a custom skill: instructions written in a `SKILL.md` file and uploaded through the Skills API. The operation that adds a new skill is Create Skill, a `POST` to the base path:

```http
POST /v1/skills
```

The path has no `{id}` segment, unlike the operations on an existing skill. A custom skill is identified by a Skills API ID such as `skill_abc123`, and a Claude Managed Agents agent definition refers to it by that ID in the `skills` list passed to `agents.create()`. Each quoting agent can then point at the same skill.